Omar has written an async function that screens messages sent to his travel-expense agent, yet it never runs. Defining it was not enough, and he can't tell what filter to give it.

The Python Claude Agent SDK runs such a callback once it is registered as a `UserPromptSubmit` hook, through the `hooks` option and wrapped in `HookMatcher`:

```python
import re
from claude_agent_sdk import ClaudeAgentOptions, HookMatcher

async def my_hook(input_data, tool_use_id, context):
    if re.search(r"\$\d+", input_data["prompt"]):
        return {}
    return {"decision": "block", "reason": "I need a dollar amount to process this."}

hooked_options = ClaudeAgentOptions(
    model="claude-sonnet-5-5",
    hooks={"UserPromptSubmit": [HookMatcher(hooks=[my_hook])]},
    setting_sources=[],
    permission_mode="default",
)
```

He omits the `matcher` argument. `UserPromptSubmit` fires on every prompt, so no tool name exists to filter on. He then opens `ClaudeSDKClient(options=hooked_options)`. As of March 9, 2026, a blocked prompt produced an empty `ResultMessage.result` rather than the reason text.